Effort levels, the `output_config.effort` values in the Messages API that control how many tokens Claude spends, carry more weight on Claude Opus 4.7 than on Claude Opus 4.6. The newer model respects the chosen level more strictly, and the difference is most pronounced at `low` and `medium`. At lower levels, Claude Opus 4.7 limits its work to what the request asked for and does not take on more than that.